**I assumed the Marketing plugin in Cowork only did after-the-fact reporting. Can it help before a campaign launches?**

It can, because reporting is only one part of it. The Marketing plugin for Claude Cowork includes a skill named `/campaign-plan`, which generates a full campaign brief. The brief covers objectives, audience, messaging, channel strategy, a content calendar, and success metrics. Reporting belongs to a different skill in the same plugin, `/performance-report`, which builds a report with key metrics, trend analysis, wins and misses, and prioritized recommendations. Reach for `/campaign-plan` when you need the brief, and for `/performance-report` when you need to see how the campaign did. Where an admin manages plugins, the Marketing plugin may not be available to you yet.